A junior investment banking analyst has been asked to show, by tomorrow, how one listed company's valuation stacks up against similar businesses. Anthropic's GitHub repository anthropics/financial-services has a slash command for this work, `/comps`, which belongs to the financial-analysis vertical plugin and is defined in `plugins/vertical-plugins/financial-analysis/commands/comps.md`.

The command builds what it calls an institutional-grade comparable company analysis, a side-by-side view of a company and its peers. The analysis covers operating metrics, valuation multiples and statistical benchmarking. The analyst supplies the target as the argument, following the command's argument hint:

```
/comps [company name or ticker]
```

Either a name or a ticker works. The repository states that its outputs are drafts for review by a qualified professional and are not investment advice.